**PlaceCall: an AI caller for US businesses**

PlaceCall is a plugin listed in the Claude marketplace on claude.com. It makes phone calls to businesses in the United States using an AI caller, so that a person can book a table, an appointment or a restaurant reservation, or have a question asked, without dialing the number personally. The user confirms each call and afterwards gets back what the business said.

The calls are real outbound phone calls placed on the user's behalf. When one ends, PlaceCall returns a structured result made of three parts. The first states whether the task was completed. The second reports what the business said. The third is a transcript of the call. A user who asked for a reservation can therefore see whether it was made and also read the exchange that led to the outcome.

The marketplace listing names four typical uses: checking whether a place is open, confirming hours or availability, asking a specific question, and booking a table.

Geographic coverage has limits. PlaceCall dials US phone numbers only, and within the United States it excludes numbers in five states: Indiana, Louisiana, Minnesota, Montana and Nebraska. A business whose number is outside the US, or in one of those five states, cannot be called through the plugin.